The regional bucket and key in an Enterprise Frontier Safeguards (EFS) project are shared resources on Claude Models on Google Cloud (Google managed), where EFS is in beta. All end customers in a platform's Google Cloud project use the project's bucket and encryption key for each region. If either becomes unavailable, every end customer who uses it is affected, and no one else is.